`/wp-repo-standard:new` is the command in WP Repo Standard, a Claude marketplace plugin, that starts a new WordPress plugin from wordpress-plugin-boilerplate. Its listing gives a sequence of steps. The command renames everything and resets the version to 1.0.0. It also creates the GitHub repo, applies the protected-main settings and pushes.